**Surely Claude runs code on every request once the code execution tool is attached? I'm worried "write me a haiku" will trigger Bash.**

Attaching the tool makes code available without making it mandatory. A supported model such as `claude-opus-5-6` evaluates whether execution would help, and it replies directly, running nothing, for three groups of requests: simple arithmetic and well-known math facts; factual, conversational, or creative requests; and simple unit conversions or translations. Your haiku falls under creative requests, so it gets a plain answer.

The same behavior means a borderline question may be answered without code when you wanted a computed check. In that case, state it in the user message of your Messages API request, with wording such as "run code to verify this."